**Q: When home care agencies start using Zingage, what do they say changes most?**

The change that Zingage's customers describe most consistently, according to Anthropic's case study of the company, is operational: their teams stop firefighting and start planning. Zingage is an AI agent platform for home-based care that uses Claude as its reasoning layer and automates agencies' back-office work.

The firefighting in question was concrete. Before Zingage, a caregiver calling out sick for a night shift meant that a manager had to wake up, check the electronic medical record for replacements, phone caregivers one by one and document the whole process. The case study also reports gains in cost, revenue and capacity at individual agencies, but the move from firefighting to planning is the change that customers describe most consistently.